**A colleague says that turning on message threads knocks our whole Claude account out of zero data retention. True?**

Your colleague is stretching a narrower fact. Message threads (the Messages API beta enabled with the header `message-threads-2026-08-12`, which holds a conversation on the server so that later requests carry only new messages) are themselves not eligible for zero data retention, or ZDR. The ineligibility applies to that feature. Using threads does not affect your use of other Claude Platform features that are ZDR eligible.

As for the thread's own contents, they stay in memory under encryption, never reach durable storage, and are deleted within 1 hour of the thread's last use.